`user_id` is the value you send to `POST /v1/organizations/rbac_groups/{rbac_group_id}/members` to place someone in a Claude Enterprise group, using an Enterprise Admin API key that has `write:rbac_groups`. The ID must belong to a member of one of the enterprise's organizations, or the Admin API answers 404. People who have not joined yet get their groups a different way, through `rbac_group_ids` on invite creation. Identity-provider-managed (`scim`) groups reject the request with 400.

```python
client = anthropic.Anthropic()

member = client.beta.organization.rbac_groups.members.add(
    "rbac_group_01UvWxYzAbCdEfGhIjKlMn", user_id="user_01AbCdEfGhIjKlMnOpQrSt"
)
```